A 401 at the poller, the host process that claims sessions from a self-hosted environment in the anthropics/claude-quickstarts sandbox demos, has two listed causes. In the first, the environment key doesn't belong to the environment recorded in `claude-lock.json`. In the second, `ANTHROPIC_BASE_URL` in `.env` points at a different API host than the one `ant apply` used. The lockfile records that host as `origin.base_url`.